An engineer at a concert-hall acoustics consultancy downloaded nothing yet. She first wants a command that shows Anthropic built the chart and images that will link claude.ai to her measurement-archive MCP server.

For an MCP tunnel release in Claude Enterprise, cosign 3 or later checks both the signature and the provenance of each artifact. She runs this in bash or zsh, replacing the placeholders with the `sha256:` digests from the MCP tunnel releases page:

```bash
(
  set -- \
    --certificate-identity-regexp '^https://github\.com/anthropics/(mcp-gateway|tunnel)/\.github/workflows/publish\.yml@refs/heads/main$' \
    --certificate-oidc-issuer https://token.actions.githubusercontent.com
  for REF in \
    us-docker.pkg.dev/anthropic-public-registry/charts/tunnel@<chart-digest> \
    us-docker.pkg.dev/anthropic-public-registry/images/tunnel-gateway@<gateway-digest> \
    us-docker.pkg.dev/anthropic-public-registry/images/tunnel-client@<client-digest>
  do
    cosign verify "$@" "$REF" > /dev/null &&
      cosign verify-attestation --type slsaprovenance1 "$@" "$REF" > /dev/null &&
      echo "Verified $REF" || exit 1
  done
)
```

Three `Verified` lines mean she can deploy by these digests; fewer mean she must not deploy. If the signing identity changes, the releases page lists the new regexp value.